An inventory system's tool server asks every caller for credentials. Its maintainer has just connected it to Claude through a tunnel and wonders whether the tunnel now logs in on the caller's behalf.

It does not. According to the `/create-docker-mcp-tunnel` command in the mcp-tunnels plugin, an Anthropic MCP tunnel carries encrypted traffic but does not authenticate to the upstream, the MCP server at the private end of the tunnel. The `TUNNEL_TOKEN` used in the setup does a different job: it authenticates the outbound tunnel connection.

If the upstream MCP server requires its own auth, the user supplies it in the same way as for any other MCP server. The maintainer therefore still has to provide the credentials that her inventory server expects, just as she would if no tunnel were involved.